"We have no API keys in the sandbox" does not settle whether a Claude Managed Agents (beta) project is affected by the Claude API's restrictions on `limited` cloud sandboxes. A restricted call can also fail when it carries an access token or another kind of Claude credential. To find self-hosted worker credentials, look for `ANTHROPIC_WORK_SECRET` and `ANTHROPIC_ENVIRONMENT_KEY`. Claude API access tokens turn up under `fdrl_`, `ANTHROPIC_PROFILE` or `ANTHROPIC_AUTH_TOKEN`. Include whatever these searches return in the migration.